**Readers say our gardening newsletter sounds different since we upgraded to Claude Sonnet 5, though the prompt hasn't changed. How do I get the neighborly feel back?**

An unchanged prompt doesn't guarantee unchanged prose. Long-form writing style might shift with any new model, and Claude Sonnet 5 is no exception. A product that relies on a particular voice should re-evaluate its style prompts against the new baseline.

For a warmer, more conversational voice, add:

```text
Use a warm, collaborative tone. Acknowledge the user's framing before answering.
```

Generate some newsletter drafts with that line in place and compare them with the voice you want. Tone has to be guided through instructions like this one, because Claude Sonnet 5 returns a 400 error for requests that set `temperature`, `top_p`, or `top_k`.